Keeping a Claude Code session's history in the prompt cache, where it is billed below the normal input price, depends on when certain settings are changed. A change of model breaks the cache, and so does a change of effort level or of fast mode. Anthropic therefore advises picking the right moments for those adjustments, a topic covered in its on-demand webinar "Maximizing Value from Claude Code".